**How to picture Claude while drafting a prompt**

A person briefing someone who has only just been brought in for a job would not assume that the newcomer knows the company, the project, or the person in charge. They would say exactly what needs doing. The same stance suits prompt writing for Claude, Anthropic's AI model, and Anthropic's recommended way to adopt it is to think of Claude as a newly-hired contractor while composing the instructions.